**Getting the review CSMs can forward instead of an engineering retro**

One incident can be written up as an internal engineering retrospective or as a document that customer success managers (CSMs) pass along, and the two use different registers. To get the second kind from Claude Cowork, say who will read it before anything else in the prompt. Describing the incident review as "customer-facing" in the opening words does this, and the technique is simply to name the audience up front.